**I've just taken over our Claude setup on Google Cloud's Agent Platform and I don't know which keys and buckets someone configured before me. Is there a way to look that up, region by region?**

Use the beta Get Google-Managed Project Data Controls endpoint in the Claude API:

```
GET /v1/organizations/providers/google/projects/{project_number}/data_controls
```

It returns a Google Cloud project's encryption keys and storage buckets for Claude on Google Cloud's Agent Platform, along with the status of each region. Put the project you inherited in `{project_number}`, and the response shows what is set and where each region stands. This GET call is the read side of the Data Controls API; changes go through a POST to the same path.